Claude can gain a Claude Tag Bundle's access in a Slack channel even when attaching that Bundle to the channel by hand would be refused by Claude Tag read-only mode. One route is a mechanism that puts a single Bundle to use across many channels together and falls outside the mode's coverage: channel rules. The Claude Tag API associated with the mode is a beta restricted to Claude Enterprise organizations.